Five steps lead from a submitted claim to a finished assessment in the claude-agent-sdk-demos research agent: (1) claim decomposition, (2) source search, (3) verification assessment, (4) context analysis and (5) source quality evaluation. They appear under the heading "Verification Process" in `fact-check.md`, the file that holds the prompt for the `/fact-check` slash command in Anthropic's repository.